A dashboard for a language-tutoring app needs only to show which Claude models are available. Its developer attached the ready-made read-only policy and then noticed that the dashboard's role could fetch far more than a model list. That is expected on Claude Platform on AWS. Three managed IAM policies, `AnthropicReadOnlyAccess`, `AnthropicInferenceAccess`, and `AnthropicLimitedAccess`, include the `Get*` and `List*` wildcards. A principal holding any of them can read every API resource except those under Safety Cases.

The way to narrow reading is to replace the managed policy with a custom policy that lists only the needed actions. For this dashboard, the custom policy would allow `aws-external-anthropic:ListModels`, which authorizes `GET /v1/models`, and `aws-external-anthropic:GetModel`, which authorizes `GET /v1/models/{id}`.